Decision Points are the last part of page 2, the Risk Mitigation Plan, in the two-page Risk Assessment Document that Claude produces under Risk Assessment and Assumption Analysis (Skill 2). Skill 2 belongs to the scientific-problem-selection skill in Anthropic's bio-research plugin. Each decision point names a month and the assumptions to be evaluated then, and it ends in one of three calls: Go, Pivot or Stop. The template reads:

```
- **Month X:** Evaluate [assumptions A, B] → Go/Pivot/Stop decision
- **Month Y:** Evaluate [assumptions C, D] → Go/Pivot/Stop decision
```